A data analyst at a Code with Claude workshop opened a second terminal tab to keep going with the exercises, ran the first program, and got an error about authentication even though things had worked minutes earlier.

The building-blocks code-along in Anthropic's cwc-workshops repository explains this error directly: an `authentication_error` means the API key isn't exported in the current shell. The one-time setup exports the key as the environment variable `ANTHROPIC_API_KEY`, and the shell running the program needs it.

In the tab where the error appeared, the analyst activates the virtual environment, exports the key and checks the setup:

```bash
source .venv/bin/activate
export ANTHROPIC_API_KEY=<your workshop key>
python check.py
```

When the setup is right, `check.py` prints three lines starting with `ok`. The analyst can then rerun `python 01_code_execution.py`.